**Q: What does Gate A in k12-check-for-understanding do?**

Gate A, a verification step in that skill from Anthropic's anthropics/k12-teacher-skills repository, checks that each multiple-choice item has exactly one defensible answer. Claude is told to take every choice in turn, including the distractors (the intended wrong answers), and write one line stating the strongest case that the choice is correct. The case may use only what the stem (the question text) and its figure state. Claude then counts the choices whose case survives.

The lines go in a scratch file, `/tmp/verify_notes.md`, not in `$OUTPUT_DIR`, where the deliverable files live. The skill explains that a case you have to type out is one you have to actually make, and it calls "Wrong because it isn't the key" the gate failing silently.